Five effort levels govern adaptive thinking on Claude Platform, where Claude determines per request whether and how much to think. From least thinking to most:

* `low`: as little as possible, skipping thinking where speed matters most.
* `medium`: a moderate amount, and routine questions can go without.
* `high`: thinking on most requests that gain from it, deep on complex ones.
* `xhigh`: more readily and more deeply than `high`, for long exploration.
* `max`: the most readily and the most deeply.

A thinking block isn't guaranteed at any of the five.